Before a feature or a new model capability joins the standard Claude API, developers can already reach it by marking their requests. Fallback credit is at that stage: it is in beta on select models, and it reduces the cost of retrying a refused Messages API request on another model. The marker is called a beta header, and one value that unlocks fallback credit is `fallback-credit-2026-07-01`.